**The life of a workflow run thread in Claude Managed Agents**

Claude Managed Agents (beta, header `managed-agents-2026-04-01`) lets an agent write a workflow, a program that runs many agents and combines what they return. One execution of that program is a workflow run. This passage follows a single thread of a run from creation to archiving.

*Creation.* Every agent in a run gets a session thread of its own, and the server creates it when the workflow needs it. A `session.thread_created` event announces the thread. Both the event and the thread carry the run's `workflow_run_id`. On other threads and their creation events, that field is `null` (`None` in Python, `""` in Go).

*Work.* The thread keeps a conversation history of its own, but its files are shared. All of a run's threads work in the session's sandbox and see the same files, including those of a memory store the session mounts. Your client can list, read, and stream the thread as it would any child thread, and it can answer the thread's tool calls from the primary stream, the stream of the session's primary thread.

*Reporting.* Four event types also reach the primary stream: `session.thread_created`, `session.thread_status_running`, `session.thread_status_idle`, and `session.thread_status_terminated`. Message events remain on the thread's own stream. Thread webhooks go out as they do for any child thread.

*Ending.* The server archives the thread by the end of the run at the latest. Archiving can happen earlier, after the thread returns its result or the run finishes with it. A thread that is still running or waiting on your client at that moment is stopped first. It then remains in the thread list with status `terminated`, and your client has no need to archive it. To halt a run's threads, ask the agent to stop the run.